"Remove" buttons are next on the to-do list for a screenwriting app, where writers attach draft scenes to a conversation with an agent and sometimes want one taken back out. The developer has two IDs in hand and is unsure which goes where.

In Claude Managed Agents, an attached file is a resource of the session (the agent's run), and the Ruby SDK detaches it with `client.beta.sessions.resources.delete`. The resource ID comes first as the positional argument, and the session ID follows as the `session_id:` keyword.

```ruby
resource = client.beta.sessions.resources.add(session.id, type: "file", file_id: file.id)

client.beta.sessions.resources.delete(resource.id, session_id: session.id)
```

The order differs from `add` and `list`, where the session ID is the positional argument. The value to pass first is `resource.id`, which looks like `"sesrsc_01ABC..."`, and not `file.id`.